**A streamed tool call block that never closes**

Imagine Claude making three strict tool calls, meaning calls to tools marked `strict: true`, where the second fails to match its schema. The Claude API response leaves out the second and third calls, while the first can stay. A client reading a stream may see the second call's block stay open. This is how strict tool calls look, on models later than Claude 5.5, when the stop reason is `schema_enforcement_failed`.